**Prefill in the Claude Messages API (beta)**

Prefill means ending the `messages` input of `POST /v1/messages` with an `assistant` turn. On models that support it, the response `content` continues directly from that turn, which constrains the output. On models without prefill support, a request ending with a partial `assistant` response returns a 400 error.

```json
[
  {"role": "user", "content": "What's the Greek name for Sun? (A) Sol (B) Helios (C) Sun"},
  {"role": "assistant", "content": "The best answer is ("}
]
```

The response `content` might be:

```json
[{"type": "text", "text": "B)"}]
```